**An unfamiliar key next to `input_schema`**

While reading a colleague's Claude API request, you might find a tool entry with more keys than `name`, `description`, `input_schema` and `input_examples`. Extra keys are not necessarily a mistake, since any single tool definition can carry further properties. None of them is required, so a neighboring tool in the same `tools` parameter may leave them out. Names to recognize among these optional properties include `strict`, `allowed_callers`, `cache_control` and `defer_loading`.